To pick out the Claude Tag domain entries that need approval, go through the rule events in the Activity Feed and check each one's `action`. Both relevant event types carry the field: `ccr_agent_proxy_rule_created` for a newly added entry and `ccr_agent_proxy_rule_updated` for a changed one. An entry that requires approval has the value `require_approval`. The feed has no record of changes made before the Compliance API was first turned on or while it was off. Claude Enterprise organizations are the only ones that can use the beta Claude Tag API.